# Worked example: checking a team's Claude usage against HIPAA readiness

A company has signed Anthropic's Business Associate Agreement (BAA) and enabled HIPAA readiness, the arrangement that lets it process protected health information (PHI) through eligible Claude API features. Before launch, an engineer lists every way the team touches Claude and checks each one.

| How the team uses Claude | Covered for PHI? |
|---|---|
| Backend calls to `api.anthropic.com` with eligible features | Yes |
| Developers working in Claude Code | No |
| Staff accounts on Claude Free, Pro, Max, or Ultra | No |
| Trying prompts in the Claude Console interface | No |
| A service calling Claude on Amazon Bedrock | No |
| An external tool connected to the application | No |
| A beta API feature | Generally no, unless listed as eligible |

Several rows need a comment. The Claude Console is a supported place to turn HIPAA readiness on, but that does not extend coverage to PHI processed through its interface, so real patient records stay out of Console testing.

Amazon Bedrock is a partner-operated platform, as is Claude Models on Google Cloud (Google managed). Anthropic's HIPAA readiness covers neither, and the engineer turns to those platforms' compliance documentation for that service. Data handled by external tools or services also falls outside the arrangement.

For the beta feature, the engineer opens the feature eligibility table in Anthropic's API and data retention documentation. Beta features are generally outside the BAA unless that table explicitly lists them as eligible.

One exclusion has no row because it is not a product choice: flagged content and legal holds are also outside what HIPAA readiness covers. The engineer records that beneath the table.